**`protocol: tcp`, `tls: skip` and `git` pushes in OpenShell proposals**

`protocol: tcp` and `tls: skip` are two options that the NVIDIA OpenShell policy advisor guide (v0.1.2) tells an agent not to propose. If a task requires native TCP or a raw TLS tunnel, the agent asks an administrator to add that access explicitly. The guide also says that a failing push with `git` is a separate L4 or protocol-specific path from GitHub REST API access, and that the agent should propose it separately.